Attention was expanding into a new generation of autonomous agents at the time of Anthropic's case study. These agents were meant to go beyond analysis and actively participate in sales workflows by proactively scheduling meetings, researching prospects before calls, and helping reps practice objection handling through AI-powered role-play. Stewart White, VP of Growth at the Claude-based sales platform, said: "We view Anthropic as a core infrastructure partner in our mission to automate the sales stack."